Non-monotonic effort curves are a measured possibility on Claude evals, meaning the score does not always rise as the effort setting rises. Each model family has its own curve, so a shape seen on one family cannot be assumed for another. Two measured cases illustrate the point. In one family, medium effort beat high effort. In another case the score curve had a knee, a bend that stays invisible when only the endpoint effort levels are sampled. Results should be re-measured on the app's own eval.